Rewriting a test to run on two implementations can weaken it. A tolerance gets looser, a field is dropped, or an exact-value check turns into `assert truthy`. The Claude Code Migration Kit counts any such weakening, once confirmed against the original test, as a defect in the rewrite and not a reviewer error, so the harness is fixed and resampled. To find these cases, `prompts/00b-judge-setup.md` assigns two adversarial reviewers who have separate contexts and batches that don't overlap.